The documented beta name of a Claude API feature is the only string to send when enabling that feature, whether through the `anthropic-beta` header or the SDK's `betas` parameter. Each feature's documentation states its exact name. The familiar `feature-name-YYYY-MM-DD` form only describes what names typically look like, and it can't be used to work one out. Context editing shows why: its beta name begins with different words than the feature's title.

```http
anthropic-beta: context-management-2025-06-27
```

An invalid name gets a `400` error response.